Why might a self-hosted Claude Managed Agents deployment reject the save of an agent that names an MCP server protected by Keycloak? One possible reason is timing: the refusal can happen while the deployment's operator hasn't yet set up their server. For the Keycloak administrator, this sets the sequence for newly created agents. The operator's server setup comes first, and afterward the administrator repeats the steps that add a Keycloak user for each new agent or subagent.